A result handed back by a capped retry loop is not always a finished turn. Take an application-defined Python loop that resends paused server-tool turns to the Claude Messages API up to five times (`max_requests=5`). When each of those requests ends paused, the loop runs out and returns whatever response came last. That response still carries `stop_reason` `pause_turn`, the value marking a server-tool loop that hit its iteration limit, and the calling code can test for it:

```python
if response.stop_reason == "pause_turn":
    print("Still paused after max_requests requests")
```